**In the pdf skill's Hybrid Approach, does Claude throw away the extracted structure and locate every field by eye?**

No. The Hybrid Approach in FORMS.md, part of the pdf skill in anthropics/skills, is meant for non-fillable PDFs where extraction misses only some elements, and it splits the work. Fields that were detected in form_structure.json, the output of structure extraction, are handled with Approach A, which uses those extracted coordinates. For the fields that are missing, Claude is told to convert the PDF to images and then use the zoom refinement technique from Approach B, the visual estimation fallback. Zoom refinement means cropping a region around a field's estimated position and examining the crop to determine precise coordinates.